At a small advertising agency, an account lead named Dele is tired of reading numbers in one place and then switching elsewhere to act on them. He asks whether a Claude plugin for marketing data only reads from his clients' platforms or can also alter things on them.

The Windsor.ai Ads and Marketing Data plugin does both, according to its Claude marketplace listing. Besides analyzing data from Windsor.ai's 350+ sources in Claude, Cowork and Claude Code, it lets users "make changes on many of them."

The word "many" limits the claim. Making changes is promised for many of the sources, not for all of them. Dele therefore can't assume that every platform he analyzes, from Google Ads to HubSpot, also accepts changes through the plugin. He should check each client's platform before planning work around that ability.